`/v1/messages/count_tokens` stands alone as the applicable endpoint for token counting's data handling terms on Claude Platform. Its job is to count tokens before requests are sent, returning an estimate of input tokens. Two statuses attach to it. For HIPAA readiness it is Eligible. For zero data retention it is also Eligible, with the condition that restrictions apply to Covered Models.